The launch-watcher agent, which monitors a Jira or Linear launch tracker as part of Anthropic's claude-for-legal Product Counsel Plugin, has a fixed label for tickets that hit one of its AI governance triggers, such as "LLM", "machine learning" or an AI vendor name. Its instructions say such tickets should be flagged with this text: "⚠️ AI component detected — needs AI governance triage before launch review." The wording places AI governance triage ahead of the launch review.